**Same message, two codes: a missing environment in the Claude Tag API**

The text `settings.environment_id: names no environment the organization can use` belongs to two error codes in the Claude Tag API, a beta for Claude Enterprise organizations. Both have status `404`.

When a setup request targets a Slack channel that is new to Claude Tag, the API sets the channel up and then tries to apply the settings. If the named environment can't be found, the code is `slack_channel_set_up_environment_not_found`. The channel now exists in a set-up state with nothing stored. Fix the environment setting, then either change the channel's settings or repeat the setup request.

The other code, `environment_not_found`, is one of the ordinary settings and channel errors. It matters here because a setup request aimed at a channel that is already set up is treated as an update and returns an update's errors. A refusal in that case leaves the channel's stored values in place, apart from the reply mode exception after a `409`.

Since status and message match, the code is what tells the cases apart. It sits in `error.details.error_code`. This channel setup error, for a refused model setting, shows the layout:

```json
{
  "type": "error",
  "error": {
    "type": "invalid_request_error",
    "message": "settings.model: must be a model the organization is offered",
    "details": {
      "error_code": "slack_channel_set_up_settings_refused",
      "slack_channel_id": "slch_011CZkZmRt4vNq8sHbYw2KdX"
    }
  },
  "request_id": "req_018EeWyXxfu5pfWkrYcMdjWG"
}
```

Three keys form the top level: `type`, `error`, and `request_id`. Within `error` are its own `type`, the `message`, and `details`, which carries the code along with the new channel's ID.